Long render times in Blender raise the question of where the polygon budget is going compared with what is visible on screen. One way to answer it is a list of meshes ordered by polygon count, each paired with its size in the active camera's final render, with flags on those that carry many polygons yet look small. Claude can produce that list from the open scene in Claude Desktop through the Blender connector.